An engineer wiring up a reconciliation workflow has to decide what runs first and what each step receives. He has two pieces from the GL Reconciler plugin in Anthropic's anthropics/financial-services repository, gl-recon and break-trace, and needs their order.

Classification comes first. The break-trace skill's description says to use it "after gl-recon has classified a break," a break being a mismatch between the general ledger (GL) and the subledger. Break-trace then takes a single break row as its input. That row carries the key, the GL values, the subledger values, the bucket and the likely cause. From it, Claude traces the break to its source and produces a root-cause statement. The engineer therefore runs gl-recon first and passes break-trace one classified row at a time.